**Q: New to Claude Code. It says "Invalid API key · Fix external API key". Does that mean Anthropic turned my key down?**

Possibly, but the message covers two different situations. In the first, the API did reject the key. That key came either from the `ANTHROPIC_API_KEY` environment variable or from an `apiKeyHelper` script, which is a command you configure in settings to fetch a key. In the second, Claude Code itself blocked a key from `ANTHROPIC_API_KEY` before the request went out. You can tell them apart by the text: a blocked key adds a description after `Fix external API key`, such as one naming a line break in the value. Run `/status` to see which credential source is active.